A backend developer at an events company runs a service that calls Zoom all day, and she wants it neither to log in before every call nor to send a stale credential. The `ZoomS2SAuth` token manager class handles this. The Zoom plugin's authentication-flows guide, in Anthropic's knowledge-work-plugins repository, provides it in Node.js and Python for Server-to-Server OAuth. The class takes the account ID, client ID and client secret, caches the access token, and computes the expiry from the `expires_in` field of the token response. The Python version checks the cache first:

```python
if self.token and time.time() < self.token_expiry - 60:
    return self.token
```

The cached token is reused until 60 seconds before expiry. Otherwise the class requests a new token automatically and records the new deadline:

```python
self.token = data['access_token']
self.token_expiry = time.time() + data['expires_in']
```